**Glossary: five terms used in a measured Claude API latency search**

A measured latency search weighs many speed changes to a Claude API workload against each other on the project's eval, within an approved budget. The baseline is the current setup.

**Configuration.** One combination of model, effort level and thinking setting. The full set crosses each current-generation model that the account can call with each effort level that model accepts and each thinking setting it accepts: on, off, or up-front thinking off. These lists are read from the current Models Overview, Effort Parameter and Thinking documentation. Other latency levers keep their baseline settings while configurations are compared.

**Quick first pass.** The screening round. It uses a subset of the eval's tasks that was written into the decision rules before any comparison. The subset is stratified, holds enough tasks for the chosen latency percentile, and keeps the hardest tasks.

**Acceptance check.** About twenty requests, spread over the task types, that confirm the API accepts a configuration. They are read only for acceptance, tokens and seconds. After the baseline run, these checks price every configuration except the baseline, which is priced from its measured cost per request. The plan names the limit that binds, dollars or minutes, and is re-priced from what each stage cost.

**Final re-run reserve.** Budget held back for one fresh full pass, plus two rounds in which each kept change is removed once. When funds are short, the plan is cut before the reserve.

**Directional report.** The outcome when the budget cannot reach a final re-run, a shortfall that is declared at the start. It gives directions with rough sizes, separates the solid ones from the hints, and states the cost of settling each.